The Claude Agent SDK is the current name of what used to be called the Claude Code SDK. It is Anthropic's kit for programmatically building AI agents with Claude Code's capabilities. The move from the Claude Code SDK comes with breaking changes, and Anthropic gives the details in a migration guide at https://docs.claude.com/en/docs/claude-code/sdk/migration-guide.